Structured outputs in the Claude API hold responses or tool inputs to a JSON schema, and that schema can use seven basic types: object, array, string, integer, number, boolean and null. The supported keywords include `enum`, `const`, `anyOf`, `allOf` and the pair `$ref`/`$defs`. A property with a fixed set of values looks like this:

```json
{"type": "string", "enum": ["celsius", "fahrenheit"]}
```